# How to Pick the Right Client Message in Zoom RTMS

These tasks map to values in Zoom RTMS's RTMS_MESSAGE_TYPE enum, as listed in the data-types reference of the partner-built Zoom plugin for Claude.

**To follow events,** send EVENT_SUBSCRIPTION (5), which also unsubscribes. Notifications come from the server as EVENT_UPDATE (6). The RTMS_EVENT_TYPE enum names these events, with 0 UNDEFINED as the default:

| Topic | Values |
|---|---|
| First packet received | 1 FIRST_PACKET_TIMESTAMP |
| Active speaker | 2 ACTIVE_SPEAKER_CHANGE |
| Presence | 3 PARTICIPANT_JOIN, 4 PARTICIPANT_LEAVE |
| Screen sharing | 5 SHARING_START, 6 SHARING_STOP |
| Connection | 7 MEDIA_CONNECTION_INTERRUPTED |
| Camera | 8 PARTICIPANT_VIDEO_ON, 9 PARTICIPANT_VIDEO_OFF |

**To announce readiness for media,** send CLIENT_READY_ACK (7).

**To start or stop receiving one participant's video,** send VIDEO_SUBSCRIPTION_REQ (28) and expect VIDEO_SUBSCRIPTION_RESP (29). This is distinct from events 8 and 9, which report a participant's camera turning on or off.

**To shut the stream down gracefully,** send STREAM_CLOSE_REQ (21). The server's reply is STREAM_CLOSE_RESP (22).

**To read related errors,** check the top of the RTMS_STATUS_CODE enum. Code 42, STATUS_INVALID_EVENT_SUBSCRIBE, means the event subscription payload is invalid, and code 41, STATUS_INVALID_CLIENT_READY_ACK, means the ready acknowledgment is invalid. On either side of them sit 40, STATUS_INVALID_RTMS_SESSION_ID, and 43, STATUS_INVALID_MEDIA_TRANSCRIPT_SROUCE_LANGUAGE, for an invalid transcript source language. "SROUCE" is the spelling that the Zoom plugin's reference gives.